A scan verdict of `warn` on a Claude Enterprise Plugin is not always milder than `fail`: it can be a failed scan that was allowed in claude.ai. The other verdicts are `pass`, `fail` and `unknown`, and none is present until the scan's `status` reads `completed`. In the Claude Plugins API, the verdict is the `assessment` value within `content_scan` on the Plugin object that Create Plugin returns. An unscanned served version has `content_scan` set to null.